A contractor has one afternoon to move a podcast transcription service's GitHub Actions jobs onto short-lived Claude API credentials. Before starting, he wants to know which access to ask the client for.

The feature is Workload Identity Federation (WIF), in which a workflow swaps a GitHub-signed identity token for a short-lived Anthropic access token. His checklist has three items:

1. **On GitHub:** a repository where he can edit workflow files and grant the `id-token: write` permission.
2. **In the Claude Console:** permission to create service accounts, federation issuers and federation rules for the client's Anthropic organization.
3. **One identifier:** the Anthropic organization ID, shown on the Console's Organization page at `platform.claude.com/settings/organization`.

He should also know the three resources involved. The issuer registers GitHub as the token source, the rule matches token claims to decide which runs authenticate, and the service account is the rule's target.